**How clearing and compaction appear in a context plot**

Tool-result clearing and compaction, two context-management features of the Claude API, leave different marks on a plot of an agent's context size per turn. Clearing shows up as a step-down on the turn where old tool results were removed, and in longer sessions the step can repeat as context climbs back over the trigger, the threshold that starts the edit. Compaction produces a larger drop each time it fires, since its summary replaces an entire run of turns and not only the tool results inside them.